A café owner pictures running out of a seasonal pastry the day before a post about it goes live. She wants to know whether queued posts can still be stopped.

The final message in the canva-creator skill's worked example, from Anthropic's small-business plugin, addresses this. After staging the sample boutique's campaign, Claude writes:

```
Your campaign is staged in HubSpot:
https://app.hubspot.com/content/12345/social/campaigns/8a72c1f4

Posts will publish automatically on schedule. You can cancel or edit
any post in HubSpot before it goes out. Anything to change before we're done?
```

The message gives the owner the HubSpot campaign link, explains that posts publish automatically on schedule, and says that any post can be cancelled or edited in HubSpot before it goes out. It closes by asking whether anything should change. For the café owner, the place to pull the pastry post is HubSpot, and the time is before its scheduled slot.